The address `mcp.ancestral-fire.com` is the destination of a connector bundled with a genealogy plugin in the Claude marketplace. That connector is one of the two items the plugin's listing shows as included. Its name is Ancestralfire, and the plugin that ships it is AncestralFire, which is meant for family history work with Claude.